**We found a bug in our sign-up flow after Continue with Claude went live. What's the way to stop new people from hitting it?**

**Answer:** Contact [Anthropic support](https://support.claude.com/en/articles/9015913-how-to-get-support) and ask them to turn off the dialog box for your connector listing. That dialog box is the prompt in Claude that offers **Continue with Claude** to people who add your connector, part of the signing in with Claude beta.

Allow for a delay. Turning it off takes about 2 hours, the same span it takes to reach users when it's turned on, so people adding your connector might still see it during that window.